**Setting up Claude in Chrome for Cowork**

Claude in Chrome is what Claude uses for browser work in Cowork, such as filling out forms in a procurement portal. Three steps come before the task begins:

1. Install Claude in Chrome.
2. Turn on the Claude in Chrome connector under Settings > Connectors.
3. Select it from the Connectors menu in the Cowork session.